Someone who wants to use Claude Science from Claude on the web, or from the Claude desktop app, has to add a plugin first. Anthropic's December 2, 2026 changelog entry, which described the beta's move out of its standalone app and into Claude, made access conditional on adding the Claude Science plugin.